**Q: Writing the ticket for our move off an earlier Claude generation. Can someone give me a checklist?**

Seven items cover a migration to current Claude models:

1. State precisely the behavior and output you want.
2. Add modifiers, meaning words that request more quality and detail.
3. Ask for features like animations and interactive elements by name.
4. On Claude 4.6 and later, swap extended thinking for adaptive thinking and use effort for depth. Claude 4.7 and later return a 400 error for `budget_tokens`.
5. Drop prefilled last assistant turns, unsupported starting with Claude 4.6 models and Claude Mythos Preview.
6. Reduce anti-laziness prompting, since Claude 4.6 models might overtrigger on it.
7. Return thinking blocks unchanged and only append to the history.